The Claude marketplace's Google Calendar listing names five situations in which connecting Google Calendar to Claude is useful. The first is understanding what's coming up. The second is scheduling new meetings by finding mutual availability, meaning times when the people involved are all free. Third comes managing a calendar by creating or updating events, and fourth is coordinating schedules across multiple people. The fifth is preparing for meetings by reviewing attendee lists and details.